A market research firm runs an agent that splits each report among several helper agents working in parallel, with a second model consulted for advice. The developer plans to divide a $10 allowance into slices, one for each helper, and wonders where to enter them.

Claude Managed Agents (beta) has no place for such slices. A multiagent session carries one session budget, a hard spend ceiling, and all of its threads draw on it together. Per-thread caps do not exist. The developer sets a single `budget` at session creation, with `max_list_cost` set to `{"amount": "1000", "currency": "USD"}`, which is $10 because the amount is in cents.

Spend is priced thread by thread at whichever model served that thread. Advisor consultations are charged to the same budget, at the advisor model's own rates, so the $10 has to cover the helpers and the advisor alike.